Shared lead pools in BoldTrail are called ponds, and a user can work with them through Claude, along with offices and the members of those offices. Putting a contact on a Smart Campaign is possible too: Claude finds the campaigns and assigns one to the chosen person. All of this is done with the BoldTrail plugin from the Claude marketplace.